Two engineers share the config for an agent that processes hundreds of supplier catalogs. One of them reads it and can't tell whether the agent is able to fan a big batch out across many agents, since the config never mentions it. The other replies that it works fine and the line isn't needed.

The second engineer is right about the behavior. Their agent uses the `multiagent_20261001` type in Claude Managed Agents (beta), where `workflows` is enabled by default. That setting governs dynamic workflows, the runs an agent can start for work with many pieces.

The recommended practice is still to write the `workflows` setting out explicitly in the agent config, even when the wanted value matches the default. Anyone reading the catalog agent's config then sees the choice directly. An agent that should go without runs gets the explicit opposite, `workflows: {"type": "disabled"}`.